Rust developers who reach Claude through Microsoft Foundry, Amazon Bedrock, Claude Platform on AWS, or Claude Models on Google Cloud (Anthropic managed or Google managed) can use the same library as those who call the Claude API directly. The library is Anthropic's public beta Rust SDK. An API key is one authentication option, and Workload Identity Federation or a profile from the `ant` CLI are the others.